**Decision guide: use a Claude Connector or build a custom MCP connection?**

The Model Context Protocol (MCP) is an open standard that defines how large language models communicate with external systems. Applications make their tools and data available through MCP servers. Anthropic's article "What is Model Context Protocol?" (October 31, 2025) sets out two paths for getting started, and the choice depends on what you need.

**Choose a Connector when one already exists for your tool.** Connectors are MCP servers that you can connect to from within Claude. They are pre-built, and they give Claude instant access to tools, databases and applications. You open Claude, browse the available connectors and click to add one. No programming is involved: you browse, install and authenticate. According to Anthropic, the growing connector library covers most mainstream tools.

**Choose a custom MCP connection when no MCP server exists yet.** Because MCP is open-source, anyone can adopt it to connect AI to applications. This path calls for knowledge of TypeScript or Python. Anthropic's assessment is that creating your own server takes some work but isn't too complex for someone who knows one of those languages. Two resources support this route:

- The Model Context Protocol documentation walks through how to build with MCP.
- The Model Context Protocol quickstart has working examples that you can modify for your needs.

**If you simply want to try MCP,** Anthropic recommends beginning by browsing for a Claude Connector that you can start using with Claude immediately.